SEP-3415 is the Events Extension, the events specification for the Model Context Protocol (MCP). It appears among the active work items of the MCP Tasks and Events Working Group, whose charter gives it the status Final. Peter Alexander, known on GitHub as @poita, is the champion of SEP-3415 and also one of the group's leads. The extension's repository is `modelcontextprotocol/ext-events`.